**Q: We still process saved Read results from older Claude Code versions, but we're on TypeScript Agent SDK v0.3.317, where `"file_unchanged"` is gone. What code keeps this working?**

Because v0.3.317 removed that variant from `FileReadOutput`, you declare it yourself and cast. This applies to Read results produced by Claude Code before v2.1.317, saved results included. Note the two import paths: `SDKUserMessage` comes from `@anthropic-ai/claude-agent-sdk`, and `FileReadOutput` comes from `@anthropic-ai/claude-agent-sdk/sdk-tools`.

```typescript
import type { SDKUserMessage } from "@anthropic-ai/claude-agent-sdk";
import type { FileReadOutput } from "@anthropic-ai/claude-agent-sdk/sdk-tools";

type FileUnchanged = {
  type: "file_unchanged";
  file: { filePath: string };
  source?: "seeded";
};

function readResult(message: SDKUserMessage) {
  return message.tool_use_result as FileReadOutput | FileUnchanged;
}
```

Pass `readResult` the user message that carries the Read result, then check the `type` of what it returns.